**When a model is retired, do scheduled agents that depend on it behave the same on every platform?**

No, Claude Platform on AWS differs. The rule applies to a Claude Managed Agents scheduled deployment (beta) whose agent version, advisor, or any agent it lists uses a retired model. Generally, the next scheduled trigger fails, writes a deployment run with `error.type: "unknown_error"`, and pauses the deployment. On Claude Platform on AWS, the deployment stays active, and every scheduled trigger records a `session_creation_rejected_error` run. That continues until you update the agent for the retired model and move the deployment to the agent's latest version by updating it with the same agent ID in `agent`. An alert that watches only for pauses would miss the AWS case.